Ramp Data is a plugin listed in the Claude marketplace, where it carries the tagline "Search and analyze Ramp spend across 50,000+ businesses." The plugin works through the Ramp Data MCP, which enables Claude users to access Ramp Data. According to the marketplace listing, that data comes from billions of dollars in real corporate spend. The plugin's page on claude.com includes an "Add to Claude" link.